`client.beta.sessions.threads.list`, from the Python SDK for Claude Managed Agents (beta), yields the primary thread along with all child threads of a session. This loop labels advisors by type and other agents by name:

```python
for thread in client.beta.sessions.threads.list(session.id):
    agent = thread.agent
    label = agent.type if agent.type == "advisor" else agent.name
    print(f"[{label}] {thread.status}")
```

The primary thread is the entry whose `parent_thread_id` is `None` (`null` in the API). Every other entry is a child thread.